**Decision record: reaching Claude Opus 4.6 from an AWS account**

**Context.** Our services run on AWS and call Claude Opus 4.6. Of the six platforms that offer the model, two are AWS routes: Amazon Bedrock (bedrock-runtime) and Claude Platform on AWS. The other four are the Claude API, Microsoft Foundry, Claude Models on Google Cloud (Google managed), and Claude Models on Google Cloud (Anthropic managed).

**Finding.** "AWS" is not enough to determine the model ID. On Amazon Bedrock, Claude Opus 4.6 sits on the `bedrock-runtime` endpoint, which serves the InvokeModel and Converse APIs and uses Bedrock-style IDs. Claude Platform on AWS uses the plain ID.

```python
def opus_4_6_id(route: str) -> str:
    if route == "bedrock-runtime":
        return "global.anthropic.claude-opus-4-6-v1"
    return "claude-opus-4-6"
```

This Python helper has a single branch because Amazon Bedrock is the only exception. The Claude API, Claude Platform on AWS, Microsoft Foundry and both Google Cloud offerings all accept `claude-opus-4-6`.

**Decision.** Each service names its route (`bedrock-runtime` or Claude Platform on AWS) and gets its ID from the helper. No service hardcodes the string, so a team that moves between the two AWS routes changes one setting.

**Time horizon.** Claude Opus 4.6 launched on February 5, 2026 and now carries the status Active (legacy): it remains usable, though it is no longer the current Opus model. It will not be retired before February 5, 2027. That date is the earliest possible retirement and not a scheduled shutdown, and we will revisit this record ahead of it.